Augment Code uses Claude on Google Cloud's Vertex AI. The company documented one enterprise customer that completed a project in two weeks, although that customer's CTO had estimated it would require four to eight months with traditional development. Anthropic cites the case in its article on the key benefits of agentic coding, where AI agents execute whole development tasks, as evidence that the speed gains extend far beyond typing assistance.